"Model Context Protocol" (MCP) is a module of the Claude Academy course "Claude on Google Cloud". It covers MCP clients, defining tools with MCP, the server inspector, implementing a client, defining resources, accessing resources, defining prompts and using prompts in the client. An "MCP review" lesson and a quiz complete the module.